Developers who want to use Anthropic's Claude models without managing any infrastructure can do so through Amazon Bedrock. The reason is its serverless design, which leaves no infrastructure for the user to look after. That design is part of how Amazon Bedrock operates as a fully managed service giving access to foundation models from leading AI companies through a single API.